If host repo state, a pre-seeded file or the wall clock can change a pass into a fail, an eval is scoring its surroundings rather than the Claude agent under test. Before iterating on the app, developers therefore spot-check the graders behind their gates, confirming that each looks at the artifact the agent really produces and that outside conditions cannot alter the verdict. The failure being ruled out is a grader escaping its fixture.